A company digest from Claude may come back with fairly basic formatting if the prompt says nothing about design. To get something resembling an online news site or a digital publication, the user describes the look in words. Claude Academy presents this as a prompting technique for triggering specific designs, and its newsletter prompt uses phrases such as "institutional publishing elements" and "print-like typography" for that purpose.